**Where should my team's Claude Code questions live? They keep landing in my DMs.**

Move them into the open. The Claude Code champion kit suggests a dedicated `#claude-code` channel, or a recurring thread in a channel you already have if you would rather not add a new one. Pin two things there: the link to the Claude Code Quickstart and one strong example. From then on, reply to questions publicly, because an answer in the channel helps everyone who reads it, not only the person who asked. Setting this up takes roughly five minutes, and after that the effort is ambient rather than a scheduled job.